**Q: We already trace our Java backend with OpenTelemetry. How do I get Claude API spans to appear as part of our own traces?**

Call the Anthropic SDK from inside one of your application's own spans. That produces three nested levels: your application span contains the SDK span, and the SDK span contains the API span.

Say your backend has a span named `summarize_issues`. When the SDK call runs inside it, `summarize_issues` is the outermost span, the SDK's span sits beneath it, and the Claude API's span sits beneath that. In Java, "inside" means you start the span, make it current with `span.makeCurrent()`, make the SDK call while that scope is open, and finish with `span.end()`.